# Memo: which of our reporting features can pre-built Agent Skills cover?

**To:** Priya, product
**From:** Dan, engineering

You listed five outputs for the reporting tool that we plan to build on the Claude API. Anthropic offers pre-built Agent Skills, which give Claude specialized expertise in areas like document creation, data analysis and file processing. Here is how your list maps onto them.

1. **Quarterly slide deck.** The PowerPoint Skill, `pptx`, creates presentations and can edit them.
2. **Sales workbook with analysis.** The Excel Skill, `xlsx`, creates spreadsheets and analyzes them.
3. **Written summary that we revise each month.** The Word Skill, `docx`, handles both creating and editing documents.
4. **One-page handout in PDF format.** The PDF Skill, identified as `pdf`, generates PDF documents.
5. **Commentary that follows our own forecasting method.** That is domain-specific expertise, which is the case for a custom Skill that we build ourselves. The Agent Skills Cookbook has examples we can learn from.

You also asked what a trial would require. The Agent Skills quickstart for the API needs a Claude Console account, which means signing up or signing in at platform.claude.com. It assumes basic familiarity with API requests. For tooling, either a Claude client SDK for our language or the pair `curl` and `jq` is sufficient, so Mei can try it from her terminal without waiting for us to pick an SDK.

I suggest starting with the slide deck, because the quickstart itself builds a PowerPoint presentation.